**Styling a card with Claude's host tokens in an MCP App**

A card with 8px corners and a 0.5px border width can be built entirely from the CSS custom properties that Claude's host client passes to MCP Apps, the interactive interfaces embedded in a conversation. The corners come from `border-radius-md` and the width from `border-width-regular`. For color, `color-background-secondary` fills the card and `color-border-primary` sets the border. The example class `.card` applies them:

```css
.card {
  background: var(--color-background-secondary);
  border-color: var(--color-border-primary);
  border-width: var(--border-width-regular);
  border-radius: var(--border-radius-md);
}
```